**Seeing which claims an identity provider sends to the Claude apps gateway**

When the `groups_claim` setting of a Claude apps gateway seems to be wrong, it helps to see which claim names arrive in each id_token. The gateway logs those names at the `debug` level of its operational log. The other levels are `info`, which applies when nothing is set, `warn` and `error`. Choosing a quieter level such as `error` doesn't suppress audit events, because the gateway emits them at every level. The level is chosen through an environment variable rather than a `gateway.yaml` key:

```
CLAUDE_GATEWAY_LOG_LEVEL=debug
```